While reviewing code, a backend developer notices that the command for unsticking a session looks up the job by the session's own identifier. She asks whether the two identifiers are guaranteed to be equal.

They are not guaranteed to be. In the openshell-policy reference in Anthropic's claude-quickstarts repository, which runs Claude Managed Agents tools in OpenShell sandboxes, `resume` frees a session's work item by the session's id. That id matched the work id in testing. The reference's ARCHITECTURE.md is explicit about the status of this match: "That is an observation, not a documented contract."

The real identifier is already within reach. The poller hands it to the `on-work.sh` script as `ANTHROPIC_WORK_ID`. According to the document, recording that value with each dispatch and refusal would remove the assumption; as written, the reference does not yet do so.